**A gain too large for the change behind it**

A small edit to a Claude-powered app followed by an outsized eval gain has two possible readings that the score cannot tell apart: a real breakthrough, or a grader rewarding some surface pattern that the edit happened to add. The `/claude-api hillclimb` workflow starts from suspicion. A few outputs are spot-checked manually and shown to the user before the result is accepted. This precaution applies when an LLM does the scoring, the arrangement known as a model-as-judge grader.